Oksana wrote her team's onboarding guide and the launch scripts that go with it. A new hire reports that the label in the guide's screenshots no longer matches what his editor shows, and Oksana wonders whether her scripts need rewriting too.

The difference is a rename of one permission mode in Claude Code. Version 2.1.200 (July 3, 2026) changed the mode called "default" to "Manual" across the CLI, the `--help` output, VS Code and JetBrains. The new name was accepted as a flag value:

```bash
claude --permission-mode manual
```

It was also accepted as a setting:

```
"defaultMode": "manual"
```

Both forms were accepted alongside `default`, so that release left scripts and settings using the old value valid. Oksana needs fresh screenshots showing "Manual", and she may write either `manual` or `default` in the scripts.